Andrew Qu, Chief of Software at Vercel and creator of the skills.sh registry for agent skills, credits skills with widening who can take part in AI. In a conversation with Anthropic he said: "Skills have opened up the door for non-technical people with a background in a specific field to contribute to the AI ecosystem." His claim is about domain experts, meaning people whose knowledge lies in a particular field rather than in programming.